A contractor joins a real-estate listings startup to build a second agent that uses the same mapping-service key as the first. The founder asks what access to grant so the contractor can wire it up, and whether that reveals the key.

In Claude Managed Agents, keys sit in vaults, the credential store, and vaults are scoped to an API workspace. Anyone holding the developer role or above in that workspace can create vaults, read them and attach them. Reading returns metadata only, since secrets are write-only.

Giving the contractor the developer role in that workspace is enough: they can find the existing vault and list it in `vault_ids` when creating a session, without reading the secret back. The founder should note how far the role reaches. It lets the contractor attach the workspace's vaults in general, and an agent can do anything an attached key allows.